**`claude self-hosted-agent-proxy download`**

The `download` subcommand fetches the self-hosted Agent Proxy version that the installed Claude Code pins. Run it on the proxy's VM after updating the proxy account's Claude Code, with the account and path from your systemd unit:

```bash
sudo -u agent-proxy -H /var/lib/agent-proxy/.local/bin/claude self-hosted-agent-proxy download --key-file /etc/agent-proxy/agent-proxy-key
```

It prints `downloaded` or `already cached:`. The download doesn't affect the running proxy, which keeps its version until it restarts.